**Where does the move off `org:billing_attribution` begin: in our code, or by contacting the customer?**

It begins in the Claude Console, and you need the Admin role in your Claude organization. Linked billing, a beta feature of Claude Platform OAuth, gives no token of their own to a customer who approved only the deprecated `org:billing_attribution` scope. To change that, open your OAuth app's **Permissions** tab and turn on two things: `billing:attribution`, which is listed under **Billing**, and **Offline access**. The default workspace check and the customer's new approval come afterward. Allow a short delay before sending requests, because `auth.claude.com` refuses a pushed authorization request with `invalid_scope` in the few minutes after a scope change, before the change reaches it.